The only web developer at a garden supply retailer wants a button that lets a shopper start browsing together with a support representative. Her token server is already running, and the shopper's side is next.

The Zoom plugin's get-started guide for the Zoom Cobrowse SDK, in Anthropic's knowledge-work-plugins repository, shows the customer side in four moves. The page loads `https://cobrowse.zoom.us/sdk.js` in a script tag, fetches a JWT (JSON Web Token) from the site's own token server, creates a `ZoomCobrowse` object with `sdkKey` and `token`, and calls `startSession()`.

```html
<script src="https://cobrowse.zoom.us/sdk.js"></script>

<script>
async function startCobrowse() {
  const token = await fetch('/api/cobrowse-token').then(r => r.json());

  const cobrowse = new ZoomCobrowse({
    sdkKey: 'YOUR_SDK_KEY',
    token: token.jwt
  });

  const session = await cobrowse.startSession();
}
</script>

<button onclick="startCobrowse()">Start Support Session</button>
```

The token comes from her server because JWTs are generated server-side to protect the SDK Secret.